On Claude Platform, a CMEK key brings a retention requirement with it. CMEK stands for customer-managed encryption keys, the option that lets Anthropic encrypt certain data at rest with a key created in the customer's AWS KMS, Google Cloud KMS, or Azure Key Vault. Any workspace that has such a key must retain data. The requirement is stated for Claude Platform and applies to the workspace that has the key.